`tool_choice` of type `any` or `tool` forces tool use, and the Claude API returns a 400 for both types on Claude Fable 5.2, Claude Mythos 5.2, Claude Fable 5.1, Claude Mythos 5.1, Claude Opus 5.6, Claude Opus 5.5, Claude Sonnet 5.6 and Claude Sonnet 5.5. Use `auto` and name the tool in the prompt:

```json
{"tool_choice": {"type": "auto"}}
```

Add `strict: true` for arguments that are valid against the schema. Structured outputs are the other option.